**Udemy Business in the Claude plugin marketplace**

Udemy Business has a listing in the Claude plugin marketplace, at claude.com/marketplace/plugins/udemy-business. The listing carries the tagline "Search and explore skill-building resources" and offers an "Add to Claude" button, so the plugin can be added to Claude from that page.

In the listing's description, the integration goes by the name Udemy Business MCP. Udemy describes it as a way of bringing the company's skills development platform, which it calls comprehensive and AI-powered, directly into a user's AI tools.

The intended audience is employees. Udemy says that they discover and access courses, which it describes as expertly curated, through personalized search and recommendations. The company attaches two further claims to this. The first is that the integration enables just-in-time learning in the flow of work. The second is that it does so with enterprise-grade security and scalability. Both are Udemy's own characterizations of its product.

Five tools come with the plugin. Four of them have names that begin with "search" and one has a name that begins with "get":

- `search_courses`
- `search_learning_paths`
- `search_lectures`
- `search_labs`
- `get_course_curriculum`

These names line up with the two verbs of the tagline. The four search tools name four kinds of skill-building resource (courses, learning paths, lectures and labs), and `get_course_curriculum` names the curriculum of a course as the thing it retrieves.